Runtime cost for a Claude Managed Agents (beta) session is based on how long the session had one or more threads running, with overlapping activity from concurrent threads counted a single time. That duration is `active_seconds` in the session's `usage` object. A separate measure sums the active time of every thread individually, so overlaps are included for each thread that took part. It carries the same name, `active_seconds`, but sits in the session's `stats` object.